Omar looks after an old lab machine running Linux and wants to hide a socket from a sandboxed job. He uses Anthropic Sandbox Runtime (srt), which builds its Linux sandbox on bubblewrap, and his bubblewrap is a 0.4 release. srt supports bubblewrap 0.4.0 and later, but his case is the one exception. A `denyRead` entry or a credential mask naming a path that is not a regular file, such as a fifo, a socket or a device node, needs 0.5.0 or newer.

The reason is a change in how bubblewrap prepares the mount point for a file bind. Older versions create a file at the destination instead of binding over what is there, which fails on a read-only mount and blocks on a fifo. Omar has to upgrade bubblewrap to at least 0.5.0.